A homeowner weighing an upgrade opens a conversation with Claude and writes: "I need to know about those things people put on their roofs that use sun - those solar panel things, I think they're called." He wants a short explanation of how they function, but nothing in his message says so.

This prompt is vague, and a prompt to Claude should be clear: simple language, an exact statement of what is wanted, and the task up front. The better version is:

```
Write three paragraphs about how solar panels work.
```

The rewrite drops the hesitation over the name, opens with the task, and specifies both the subject (how solar panels work) and the form of the answer (three paragraphs).